**My department chair says AI means we have to tear up everything at once: content, teaching methods, exams. Does Claude Academy's course on teaching AI Fluency agree?**

It doesn't treat disruption as hitting everything equally. The lesson "AI's impact and your discipline" says AI disruption isn't uniform: some areas transform while others remain stable. It offers two possible patterns. In one, the curriculum holds steady and the assessments are what transform. In the other, pedagogy evolves while the core content stays constant. These are illustrations, and patterns vary, so a department should look at curriculum, pedagogy, and assessment individually before assuming all three change together.